**Q: I want each Claude Managed Agents session held to five dollars. What do I enter, and is five an exact ceiling?**

Enter "500", because a session budget's amount is in cents. The budget is a dollar cap on one session's list cost, and the platform meters three things against it: tokens, web searches, and session running time. Treat the ceiling as close rather than exact, since the session pauses at the cap or a fraction past it. When that happens it reports `stop_reason: budget_reached`. The pause is reversible: if the work deserves more money, raise the budget and the session resumes.